Aisha is a site reliability engineer in the middle of a long Claude Code session. She edits an `export` line in `~/.zshrc` to change `API_TIMEOUT_MS`, returns to the running session, and wonders why it should still be using the old number.

Claude Code looks at shell environment variables when it starts. A change made in the shell afterward reaches it only on the next launch of `claude`. Aisha therefore exits the session, makes sure her shell holds the new value, and starts again:

```bash
export API_TIMEOUT_MS="1200000"
claude
```

If she expects to adjust values mid-session often, the `env` key of a Claude Code settings file behaves differently. Those entries are reapplied to a running session when the file changes, except for features such as OpenTelemetry monitoring that read their variables once at startup.